**We're a dev team living in Jira all day. What does Claude actually do for teams like ours inside Atlassian's products?**

For Atlassian customers that are software and IT teams, Claude handles code review and code generation, according to Anthropic's Atlassian case study. That work often calls for reading across large repositories. Some customers take it a step further: they hand a Jira ticket directly to a Claude-powered agent, and the agent picks up the work and carries it out. Developers also have Rovo CLI, Atlassian's primary developer AI experience, which Claude powers.